**monday.com AI Connector: can it flag slipping work, or only things that are already late?**

Both. The monday.com listing in the Claude marketplace says that agents using the monday.com AI Connector can surface three kinds of trouble: overdue work, at-risk work and deadline risk. Overdue work covers what is already late, while the other two concern work that may still slip. The listing describes agents surfacing these across monday.com boards, items, owners, projects and portfolios, so the view isn't limited to a single board.